**Before writing scheduling code for Claude Managed Agents, how can I tell whether my installed tooling supports deployments?**

Test for it, because deployments are newer than the rest of the Managed Agents surface. An installed CLI or SDK may lack `ant beta:deployments`, `client.beta.deployments` or `client.beta.deployment_runs`.

For the `ant` CLI:

```sh
ant beta:deployments --help
```

For the Python SDK:

```python
hasattr(client.beta, "deployments")
```

When the check fails, fall back to raw HTTP: call `POST /v1/deployments` with the `managed-agents-2026-04-01` beta header. Leave a note in the code marking which of those requests simplify to SDK calls once you upgrade.